**Decision guide: what does the pptx skill do with your starting material?**

The pptx skill from Anthropic's anthropics/skills repository picks its route according to what the user brings.

**No existing file?** Claude writes a `pptxgenjs` script and builds a structured deck: theme, layouts, placeholders and sections. The skill prefers this because the result can be restyled from one place and is easy to work with in PowerPoint. Only a request for a quick throwaway skips it.

**An old `.ppt`?** Convert it first with `python scripts/office/soffice.py --headless --convert-to pptx file.ppt`.

**A `.potx` template?** It unpacks and packs the same way as a `.pptx`, and the output should keep the `.potx` extension. To preview it, copy it to a `.pptx` name, since the thumbnail script takes nothing else.

**Unsure which template slides to use?** Run `python scripts/thumbnail.py template.pptx template-thumbs`. The labeled grid lands in `template-thumbs.jpg`, or in `template-thumbs-N.jpg` files beyond 12 slides. Name the second argument after the deck every time, because the default `thumbnails` silently replaces another deck's grids. Use the grid to analyze the template, not to check final visuals.

**Scripting the XML changes?** Parse with `defusedxml.minidom`; `xml.etree.ElementTree` corrupts the deck by rewriting namespace prefixes.

**More slots than content?** Delete the spare slot's whole group, image and text boxes together, rather than only its text.

**Writing lists and headings?** Give each item its own `<a:p>` paragraph with the sibling's `<a:pPr>` copied to keep spacing. Bullets inherit from the layout and are overridden only with `<a:buChar>`, `<a:buAutoNum>` or `<a:buNone>`, never a typed `•`. Titles, section headers and inline labels get `b="1"` on `<a:rPr>`, and any `<a:t>` with leading or trailing spaces needs `xml:space="preserve"`.